**Did onboarding get faster at Deepgram after it moved its engineering onto Claude?**

Yes. Anthropic's case study on Deepgram reports that, once the speech-model company had rebuilt its engineering on Claude, new hires onboarded in hours and days rather than weeks. The study describes this as a company-wide result, not one limited to a single team. It separately notes that Deepgram made a hard cutover to Claude Enterprise in mid-2026, under which accounts for new hires were issued automatically before their first day. As an individual example of a fast start, the study mentions one new hire who shipped 40+ substantial pull requests within six weeks.